**Analytics under forced gateway login or custom OAuth in Claude Code 2.1.247**

Analytics in Claude Code changed in version 2.1.247 on August 26, 2026, for two configurations: managed settings that force gateway login, and a configured custom OAuth deployment. In those cases analytics stayed off from startup, instead of only after login. Version 2.1.251 (August 28, 2026) later changed analytics to no longer turn off before sign-in solely because managed settings force gateway login; they stayed off once signed in to the gateway or via `DISABLE_TELEMETRY`.